**Why a deleted 3P conversation can't be restored**

An administrator who wipes a device and later needs a user's old conversations back will find nothing to restore them from, unless an export or copy was made beforehand or the conversation ran as an SSH remote session. That limit comes from how Claude Desktop on third-party (3P) stores data: it keeps conversation history only on the device. Removing it there is unrecoverable.